**Postmortem: a cached system prompt that never paid off (Claude API, TypeScript SDK)**

*Summary.* A support bot running on `claude-opus-5-6` sent a long product manual as its system prompt with top-level `cache_control: { type: "ephemeral" }`. Prompt caching reuses an identical request prefix across calls. The team expected cheaper input and did not get it.

*Detection.* An engineer printed the three token counters that every response carries in `response.usage`:

```typescript
console.log(response.usage.cache_creation_input_tokens); // written to the cache
console.log(response.usage.cache_read_input_tokens);     // served from the cache
console.log(response.usage.input_tokens);                // uncached
```

The second line printed zero on every call, although the manual had not changed.

*Impact.* Each counter is billed differently. Uncached tokens cost full price, and tokens written to the cache cost about 1.25x. Only tokens read from the cache are discounted, at a fraction of full price that differs by model, so one figure cannot be applied to all models. With no reads, the bot never received that discount.

*Cause.* The system prompt began with a generated identifier:

```typescript
const system = `Request ${requestUuid}\n${manual}`;
```

Caching is a prefix match, and any changed byte invalidates everything after it. A fresh UUID at the top made every prefix unique. No error appeared, which is why this kind of fault is called a silent invalidator.

*Fix.* The UUID was removed from the system prompt, and `cache_read_input_tokens` became nonzero on repeated requests.

*Follow-up.* A read count of zero across repeated requests that should share an identical prefix now triggers an audit for the usual culprits: `Date.now()` or a UUID in the system prompt, keys serialized in a non-deterministic order, and a tool set that varies between requests.